**We have three services with three thinking configs: `disabled`, `between_tools`, and a fixed budget. Which ones survive a move to Claude Opus 5.6?**

None of the three carries over. In Messages API code, the fix depends on the model each service runs now:

- **`disabled` thinking type:** remove it when coming from Claude Opus 5, 4.8, 4.7, 4.6, 4.5, 4.1, or Claude Sonnet 5. Thinking is always on for Claude Opus 5.6.
- **`between_tools` thinking type:** remove it when coming from Claude Sonnet 5.5.
- **Thinking budget:** replace it with an effort level when coming from Claude Opus 4.6, 4.5, or 4.1. Claude Opus 5.6 rejects thinking budgets.

For the effort level, start at `medium` and compare quality, cost, and latency on your own tasks.